A working group in the Model Context Protocol (MCP) project exists to build a concrete solution. Its output takes the form of Specification Enhancement Proposals (SEPs), reference implementations, or stewardship of an endorsed project such as the Inspector, the Registry or an SDK. The people who run a working group are called Leads, and the group lasts until its deliverables are complete. Transports is one example of an MCP working group.